**Q: We use a PAC file and inspect TLS at the proxy. Will all Claude Desktop traffic on Claude for Government go through it, including on Linux?**

Not all of it. Claude Desktop follows the operating system's proxy settings, and that includes PAC URLs, so your PAC setup is picked up from the system. Some traffic bypasses the proxy, however. The case that matters for your Linux devices is the Cowork sandbox, the virtual machine where Cowork runs shell commands. Where no proxy settings reach that sandbox, as on Linux, its commands connect directly.

TLS inspection at your proxy should work with the app. Validate it in your own environment before rollout instead of assuming it does.